To cut down on AWS clutter, an engineer at a parcel-tracking company proposes merging two S3 buckets of Claude safety data. One serves a dispatch tool that uses Claude through Amazon Bedrock, and the other serves a customer chat built on Claude Platform.

The merge has to be dropped. The chat's bucket is customer-owned storage, part of Enterprise Frontier Safeguards (EFS, in beta), which keeps a Claude Platform workspace's Sealed Safety Data in a bucket in the company's own cloud account. That bucket must not also be used for Enterprise Frontier Safeguards on Amazon Bedrock.

The company keeps both buckets. The Claude Platform one has its KMS key and its IAM roles, which a single setup file creates with CloudFormation or Terraform, or which the team creates individually with its own tooling.